The `String` form of `.model(...)` on `MessageCreateParams.builder()` calls `Model.of(...)` internally. Builder methods in the Anthropic Java SDK that accept an enum-like type often, though not always, offer such an overload.

```java
MessageCreateParams params = MessageCreateParams.builder()
    .model("some-new-model") // same as .model(Model.of("some-new-model"))
    .maxTokens(1024L)
    .addUserMessage("Hello, Claude")
    .build();
```

Strings and `of(...)` mainly serve undocumented or not yet supported values until an SDK release adds them. Otherwise, a typed constant like `Model.CLAUDE_OPUS_5` is preferred because it gives auto-complete and deprecation warnings.